A study monitor reviewing records finds one participant whose nausea went from mild to severe and back, and another whose dizziness comes and goes. Each has a single line with one start date, and she suspects that is too little. The customizable example text in section 8.3.4 of the clinical trial protocol template, from the clinical-trial-protocol skill in Anthropic's anthropics/healthcare repository, asks for more in both cases.

Changes in the severity of an adverse event (AE) are documented so that the duration of the event at each level of severity can be assessed. For the nausea, the record needs to show when the severity changed. AEs characterized as intermittent require documentation of the onset and duration of each episode, so every dizzy spell needs its own onset and duration. These expectations apply where a trial's protocol adopts the example wording.